# `client.beta.compliance.review.cases` (Anthropic Python SDK)

`client.beta.compliance.review.cases` is the beta resource for compliance review cases in the Anthropic Python SDK. Its `retrieve(case_id)` method calls GET /v1/compliance/review/cases/{case_id}, and its `respond(case_id, **params)` method calls POST /v1/compliance/review/cases/{case_id}/respond. Each of the two returns a `BetaComplianceReviewCase`. The `list(**params)` method calls GET /v1/compliance/review/cases and returns a `SyncPageCursor[BetaComplianceReviewCase]`. In the example, `client` is the SDK client and `params` holds request parameters.

```python
case = client.beta.compliance.review.cases.retrieve(case_id)
page = client.beta.compliance.review.cases.list(**params)
answered = client.beta.compliance.review.cases.respond(case_id, **params)
```